William Bondurant, CTO of RAINN (the Rape, Abuse & Incest National Network), said every channel the organization builds has to be anonymous, confidential and encrypted. His reasoning is that survivors may fear repercussions for reaching out and need to trust the channel completely. He added that this trust must extend to the platform itself and not rest only on RAINN's promise. In his view, Signal, WhatsApp and Telegram work because no one, whether employees or bad actors, can see the messages.